Not every account in a Claude organization belongs to a person. Claude Platform OAuth (beta) calls the non-human ones service accounts. One of them matters for billing: when your back end charges a request to a customer, it authenticates as a specific account in your own organization, known as your app's operator service account.